**Forecasting spend before a move from Claude Haiku 4.5 to 5.5**

*Finance wants a number. My plan is to take last quarter's Haiku 4.5 token totals and multiply them by the Haiku 5.5 rate. Good enough?*

That plan uses the wrong counts. Text tokenizes to approximately 30 percent more tokens on Claude Haiku 5.5 than on Claude Haiku 4.5, and the exact increase varies with content, so old totals don't carry over. Run your prompts through token counting again with the new model named:

```json
"model": "claude-haiku-5-5"
```

Then rebuild the estimate from those fresh counts and Claude Haiku 5.5's own prices. Include its higher prices for long prompts, which matter if part of your traffic sends large inputs.